**Adding a champion plugin through the desktop prompt box**

In the Claude desktop app, the **+** button beside the prompt box is the entry point for plugins once a local session is running in the **Code** tab. It leads to **Add plugins**, or, when the menu shows **Plugins**, to that item followed by **Browse plugins**. A user who picks `champion-kit` there is asked for a scope and usually chooses their user account. Entering `/champion-kit:` afterwards lists the commands of the newly installed Champion Kit plugin.